Keeping certain Claude Files API uploads apart from the rest takes a dedicated workspace plus API keys scoped to it, used exclusively for reaching those files. The reason is the broad reach of the Default Workspace: all service accounts, and all users with an organization role that permits API access, can use it no matter which other workspaces they belong to.